Quarter end has arrived, and a portfolio manager has a file of everything her fund owns. From it she must produce slides on returns, an account of which positions drove them, and a paper for the committee that approves investments.

Asset management teams can generate these documents from their holdings data with Claude for Financial Services, Anthropic's offering for financial firms. It produces IC memos (papers for an investment committee), performance decks, portfolio reviews, and portfolio attribution, which breaks returns down by their sources.

Claude synthesizes positions and attribution, while the team shapes the investment thesis. The manager supplies the holdings data and receives the assembled material. The argument about why the fund holds what it holds, and what it should do next, stays with her and her colleagues.